**Q: I heard that someone senior at the Garvan Institute credits Claude with making research more interdisciplinary. Is that right?**

Yes. Professor Sarah Kummerfeld, Chief Scientific Officer of the Garvan Institute of Medical Research, made that claim in a Q&A with Anthropic. She observed that research becomes very focused very quickly, with people working on a single gene and trying to solve a disease that affects it.

Claude, she said, lets one person interrogate knowledge from many different fields, including areas "well out of the researcher's wheelhouse." Kummerfeld said this wasn't possible when a human expert had to be found in every single one of those fields.